Suppose an organization wants its developers to keep opening outside websites in the Claude Code desktop app's Browser pane, but doesn't want Claude reading or acting on those pages with its tools. Blocking navigation with `disableBrowserExternalNavigation` would be too broad, because that key takes external browsing away from the people too. The managed setting that fits is `browserExternalPageTools`, placed in `managed-settings.json`:

```json
{
  "browserExternalPageTools": "disabled"
}
```